A pet-boarding kennel gives its agent two abilities that run on the kennel's server: checking free runs and cancelling stays. The first draft executes both the instant the agent asks, so a stay was cancelled before staff saw the request.

In Claude Managed Agents (beta), each such request arrives as an `agent.custom_tool_use` event, and its `evaluated_permission` field (Java, PHP: `evaluatedPermission`; C#, Go: `EvaluatedPermission`) tells the client which path to take:

- **`allow`:** run the tool and send a `user.custom_tool_result` right away.
- **`ask`:** send a `user.tool_confirmation` first, with `result` set to `"allow"` or `"deny"`. Run the tool and return its result only if the call was approved.
- **A denial:** send no result, because the server answers the call itself.

Branching on this value lets allowed lookups go through immediately while calls marked `ask` wait for a staff member.